`client.beta().environments()` is the Anthropic Java SDK's entry point for managing environments in Claude Managed Agents (beta). `list()` is called without arguments. `retrieve`, `archive` and `delete` each act on one environment and take its ID. After `archive`, the environment is read-only and existing sessions continue; `delete` applies only if no sessions reference the environment.

```java
var environments = client.beta().environments().list();
var env = client.beta().environments().retrieve(environment.id());
client.beta().environments().archive(environment.id());
client.beta().environments().delete(environment.id());
```